**monday.com in the Claude marketplace**

The monday.com listing in the Claude marketplace, found at claude.com/marketplace/plugins/monday, offers monday.com project management and CRM (customer relationship management) as something a user can add to Claude. Its summary names the areas covered: projects, tasks, portfolios, boards, workflows, milestones, dependencies, forms, dashboards, cross-project portfolio status and critical paths. The page carries an "Add to Claude" link.